**Worked example: testing file staging by hand in Claude Managed Agents**

A developer runs Claude Managed Agents (beta) with one self-hosted sandbox per session. A spawn script, called by `ant beta:worker poll --on-work`, launches each sandbox. She wants to create one session with cURL and watch a file arrive in it.

**Getting a token.** Her cURL request reads its access token from `ANTHROPIC_AUTH_TOKEN`. She configures Workload Identity Federation and keeps the default `workspace:developer` scope. Next she exchanges her workload's identity token for an access token. She opens a separate terminal for the test and sets the variable only there, since `ANTHROPIC_AUTH_TOKEN` overrides federation settings.

**Creating the session.** Anthropic won't mount a file or a GitHub repository into her sandbox, so she must tell her own script what to fetch. She includes this value as the session's `metadata`:

```json
{"input_file": "s3://my-bucket/data.csv"}
```

Had the test involved code in place of data, a commit SHA would have served as the reference.

**Following the work item.** The poller claims a work item from the environment's work queue and hands it to her script. The item identifies the session by ID and says nothing about `input_file`, because metadata isn't carried on work items. Her script calls `GET /v1/sessions/{session_id}` with that ID and finds the S3 path in `metadata`.

**Staging.** The script downloads `data.csv` into the working directory and waits for the copy to finish, so the file is in place before any tool runs.